Adding a logo to a Word document with the `docx` library means supplying the file's contents as `data`, its size and rotation in degrees as `transformation`, and alt text. The DOCX Library Tutorial in Anthropic's resume-generator demo (claude-agent-sdk-demos) states two requirements: the format must be given as `type` (one of png, jpg, jpeg, gif, bmp, svg), and `altText` needs all three of `title`, `description` and `name`. These options go to `ImageRun`:

```javascript
new Paragraph({
  alignment: AlignmentType.CENTER,
  children: [new ImageRun({
    type: "png",
    data: fs.readFileSync("image.png"),
    transformation: { width: 200, height: 150, rotation: 0 },
    altText: { title: "Logo", description: "Company logo", name: "Name" }
  })]
})
```